**Worked example: formatting figures for an S&P Global tear sheet**

The S&P Global tear-sheet skill, found in Anthropic's anthropics/financial-services repository, sets fixed rules for how numbers appear in its company summaries. Consider a hypothetical company with revenue of about $4,916 million in FY2024, down 2.3% from the year before.

**Choosing the unit.** Currency is USD, shown in millions unless company revenue exceeds $50B. Above that threshold the skill switches to billions with one decimal. This company is far below $50B, so millions apply.

**Placing the unit.** The column header carries it, as in "Revenue ($M)". Cells hold plain numbers with commas as thousands separators and no dollar sign, so the revenue cell reads "4,916" and not "$4,916".

**Labeling the period.** Fiscal years are written as actual years, such as FY2022, FY2023 and FY2024. Relative labels like FY-2 or FY-1 are never used.

**Showing the decline.** Negative values go in parentheses and percentages take one decimal place, which gives (2.3%).

| Fiscal year | Revenue ($M) | Growth |
|---|---:|---:|
| FY2024 | 4,916 | (2.3%) |

**Deciding what belongs in the grid.** Revenue figures suit a bordered table because the skill reserves bordered tables for financial data. The key metrics at the top of the page, namely market cap, EV (enterprise value) and stock price, are treated differently. They are displayed as inline key-value pairs in the header, for example "**Market Cap** $124.7B", and do not get a separate bordered table of their own.